**Do tool round trips bring the refresher closer?**

No. If one user request triggers six API calls while the orchestrator runs commands and dispatches subagents, the refresher clock in Anthropic's orchestration mode example (Claude API, Python, `claude-opus-5-6`) still advances by exactly one. The interval is measured in user turns, because `ModeAgent.turn` adds 1 outside its tool loop. The clock restarts at 0 each time the entry text `MODE_ENTER` or the short reminder `MODE_REFRESH` goes out as a mid-conversation system message (supported models and platforms only). The counter's name is `_turns_since_reminder`, and a refresher becomes due under this test:

```python
elif self._turns_since_reminder >= TURNS_BETWEEN_REFRESHERS:
```